`supplier-escape-to-alternate-source`, a skill in Anthropic's Claude for Manufacturing plugin, requires no connector. Where they are connected, it reads Microsoft 365 and the ERP, either Oracle NetSuite or Infor M3. Without them it runs on pasted findings, uploaded drawings and file exports. Its inputs include the nonconformance, which may come from inspector notes, an inspection export or a customer complaint, and the drawing and specification in PDF form.